**Claude Tag reading other channels**

Claude Tag can read a public Slack channel other than the one where you asked, provided Claude is a member of it. This works from all four starting points: a public channel, a private channel, a group DM, and a one-to-one DM with Claude. There is one exception. When the channel or group DM in which you ask includes guests, Claude cannot read the other channel.